`/workspace` is the location inside the session sandbox that built-in tools act on in Claude Managed Agents (beta). The tools are the same ones that the Claude Agent SDK runs in your process against your filesystem, and you enable them on the agent:

```python
tools=[{"type": "agent_toolset_20260401"}]
```

Because they operate in the sandbox, the SDK's `cwd` and `add_dirs` options (TypeScript: `additionalDirectories`), which point at local paths, give way to a different mechanism: you upload or mount files as session resources.